An IT director at a regional bank hears four requests in one week. The web team wants a check before customers join video appointments, support wants better evidence when calls fail, branches want their lobby kiosks approved, and a developer wants some features limited to capable browsers. The probe-sdk skill in the partner-built Zoom plugin for Claude, in Anthropic's knowledge-work-plugins repository, lists four high-level scenarios for the Zoom Probe SDK that match them:

- A pre-join diagnostics page before the Meeting SDK join action.
- A support workflow that captures a structured report for customer troubleshooting.
- A device certification flow for kiosk or controlled endpoint environments.
- Browser capability gating for advanced media features.

All four rest on the Probe SDK's purpose, which is client-side diagnostics and readiness scoring. The skill keeps further detail in `scenarios/high-level-scenarios.md`.